**Q: I started a 30-second churn load test in the MCP Inspector and it quit after about a second. The server was rejecting sessions, but I thought failed connections weren't counted as errors?**

**A:** You're half right. With `--load-churn`, which has every worker open and close fresh sessions throughout the run, a session that fails to open is not a call error. It does count toward the early stop, though, the safeguard that ends a run once 50 calls in a row have thrown or calls have done nothing but throw for a full second. A server that refuses every session therefore stops the run in about a second. Check `failed` and `errorMessages` in the summary's `churn` block to see why the sessions were refused.